A podcast producer's booking tool has stopped renewing its Zoom access, and retrying the renewal has not helped. Samira, who supports the tool, sees `invalid_grant` in the error response.

This Zoom OAuth error is caused by an authorization code or refresh token that has expired or was already used. The authentication-flows guide in the Zoom plugin, part of Anthropic's knowledge-work-plugins repository, gives the solution as restarting the OAuth flow or re-authenticating. Its example handles the case during a token refresh:

```javascript
try {
  const token = await refreshAccessToken(refreshToken);
} catch (error) {
  if (error.response?.data?.error === 'invalid_grant') {
    // Refresh token revoked or expired — re-authenticate
    redirectToOAuthFlow();
  }
}
```

When the refresh fails with `invalid_grant`, the code treats the refresh token as revoked or expired and sends the user back through the OAuth flow. Samira adds this check so the producer is asked to authorize again.